A clinic student's to-do list for the morning has two items: bring her professor up to date on a case, and confirm a client's appointment in writing. The legal-clinic plugin in Anthropic's claude-for-legal repository handles these with different commands.

`/status [audience]` is for updating someone on a case. It produces a summary tailored to whoever will read it: the client, the professor or the court. She names the reader in place of `[audience]`.

`/client-letter [type]` is for routine correspondence and works from templates. It covers appointment confirmations, document requests and status updates, with the kind of letter given in place of `[type]`.

Her professor's update therefore comes from `/status`, and the appointment confirmation from `/client-letter`. As with all of the plugin's output, both are drafts for her analysis and for attorney review.